A product manager at a nonprofit is tired of advisory panels that see a finished design and comment too late to change it. He asks how users could have a standing role in decisions.

The National Domestic Workers Alliance (NDWA) offers one structure. Its worker governance of Ask Aya, the AI support tool it built on Claude, runs through three councils: one for nannies, one for cleaners, and one for home care workers. Each is made up of elected representatives of workers from across the country. All three take part in an AI working group, and they shape product decisions monthly. Chief Strategy and Impact Officer Alistair Stephenson told Anthropic that the councils are "not a feedback afterthought" and not a group that simply gets sent the PDF. He said they are baked into NDWA's working cycles.